What began as a bundle of dog-walking visit notes now covers cats, rabbits and parrots, so the developer of a pet-sitting marketplace wants to change its label from `dog-visit-notes` to `pet-visit-notes` in the next update.

The bundle is a custom Agent Skill, and the label is the `name` in its `SKILL.md` frontmatter. A new version cannot change it: the `name` in an upload to `client.skills.versions.create` must match the Skill's existing name. The next version therefore keeps `dog-visit-notes`, with the full file set re-uploaded and the wider instructions inside.

If the new name matters more, the developer can upload the renamed folder as a separate Skill with the Python SDK and point Messages API requests at its ID:

```python
import anthropic
from anthropic.lib import files_from_dir

client = anthropic.Anthropic()

skill = client.skills.create(files=files_from_dir("pet_visit_notes"))
print(skill.id)
```